A silversmith's assistant generates an image of a necklace being worn and zooms in on the clasp. The hallmark has vanished, although his prompt said "preserve branding".

According to the QuickDesign skill in the `quickdesign` plugin (anthropics/claude-plugins-community), Nano Banana 2 does this routinely with visible text such as engravings, brand wordmarks, care labels, model numbers and billboard text in a scene. It drops engravings entirely, smears printed labels into illegible squiggles, and replaces logos with similar-but-wrong glyphs. The skill's mitigation is to name the specific text in the prompt instead of using a vague phrase like his. Its example, where `@Image2` is the second reference image, reads:

```
"preserve the engraved 'OTTA 925' wordmark on the silver clasp exactly as in @Image2"
```

The skill adds that a validator service checks for this, and that a candidate image which drops fine print should be retried with a sharper prompt.